A property-management firm lets tenants report broken heaters and leaking taps through a web form. In the Java controller behind the form, the first line builds an AI triage agent and the second line starts it working. The app is about to go to production.

With Claude Managed Agents (beta namespace in the Anthropic Java SDK), that first line is in the wrong place. Agents persist and are referenced by ID, so `client.beta().agents().create()` belongs in setup and should not run in the request path. The controller only needs the stored agent ID, which it passes to `client.beta().sessions().create(...)` for each tenant report.

Creating an agent from Java code is intended for cases where provisioning has to be programmatic. If the firm has no such requirement, the recommended route is to define the agent in a version-controlled file and sync it with the CLI command `ant apply`.